**Q: Each turn I send Claude a progress note, and I strip the stale notes out of the history to keep things tidy. Good practice with prompt caching?**

Removing them works against you. The Claude API prompt cache matches the request prefix byte for byte, so deleting an old note changes an earlier turn and invalidates everything after it. Two habits keep the cache intact:

1. Place per-request text, such as a status line, at the end of the newest user turn, after the last cache breakpoint (the marker where the cached prefix ends).
2. On later requests, resend every earlier turn exactly as you first sent it, old status line included.

The history will collect outdated notes, and they should stay where they are.